**Q: I finished the research step in Anthropic's clinical trial protocol skill. Where does the readable summary end up, and what is it built from?**

Look for `waypoints/research_summary.md`. In Research Only mode of the clinical-trial-protocol-skill, from the anthropics/life-sciences repository, the summary is produced after Step 1 (the research on similar trials and FDA guidance) completes successfully. The skill has Claude read two files from the `waypoints/` directory, where the workflow stores its data:

- `waypoints/intervention_metadata.json`, which holds the intervention details.
- `waypoints/01_clinical_research_summary.json`, which holds the research findings.

From those two JSON files, Claude is told to create a formatted markdown summary and write it to `waypoints/research_summary.md`.